Bad margin data most often starts with one supply-house invoice that covers several jobs, an arrangement that is ordinary in the trades, according to Anthropic's small-business plugin. The remedy depends on what evidence exists. Job names or purchase order references printed on the lines allow a line-by-line split. An allocation supplied by the owner can be followed too, and it should be recorded so that the vendor's next bill is handled the same way. Both methods are directions to Claude in the coding rules of the plugin's ap-processor skill.